A Claude organization merge that has been accepted on just one side stays incomplete, unless the person who initiated it is also an Admin/Owner of the invited organization, in which case a single approval is enough. Otherwise each side has to act. For the parent organization, which stores the shared single sign-on settings, an Owner or Admin of an organization already under it uses the proposal email's link or Organization settings > Organization and access > Pending Organizations. For the invited organization, an Owner or Primary Owner accepts by going to claude.ai/settings/join-proposal.